A mistyped token URL or a missing scope on an MCP tunnel connector in Claude Enterprise can't be edited afterward when the OAuth values are stored on the connector. The Owner deletes the connector and creates it anew, and every member then reconnects. The same reconnection follows when an MCP server's existing connector is removed, a required first step before adding one that has the Tunnel OAuth configuration turned on.